**Glossary: terms in a self-hosted Managed Agents deployment**

**Self-hosted sandbox.** A place on your own infrastructure where a Claude Managed Agents session's tools execute. The feature is in beta on three platforms: the Claude API, Claude Platform on AWS, and Claude Models on Google Cloud (Anthropic managed).

**Worker.** The process that claims work items from an environment's work queue and submits results back to sessions. On Claude Models on Google Cloud (Anthropic managed), you write the worker yourself, and it calls the Environments Work endpoints.

**Environment service key.** The credential in `ANTHROPIC_ENVIRONMENT_KEY`. It grants two abilities: polling the environment's work queue and returning results to sessions. A secrets manager is the right home for it; environment files and sandbox images are not. Suspected exposure calls for immediate rotation. A worker that uses Managed Agents through a cloud platform authenticates with that platform's credentials instead of this key.

**Per-session secret.** A value that a claimed work item can carry, named `secret` (`Secret` in C# and Go). The worker presents it in place of the environment service key. Three handling rules apply:

- Hand it to the sandbox that serves its session and to no other.
- Keep it out of images and shared volumes.
- Never write it to a log.

**Memory store endpoints.** The endpoints through which a session's memory stores are reached. They reject the environment service key, so the per-session `secret` is required. A worker that polls the queue without trouble yet cannot reach a memory store should be checked for whether it is using the work item's `secret`.